Saving a set of IP ranges that omits the admin's own network leaves that admin blocked along with everyone else there, and the same is true for an owner in Claude Enterprise. An optional way back in exists for this case. With it enabled, the blocked admin or owner can access only the settings for the list itself, while the rest of the organization stays closed. The feature that carries this lockout risk is Claude's beta IP allowlisting.